**Tools that merchant-mcp-server does not serve**

merchant-mcp-server in Anthropic's anthropics/commerce-agents repository leaves out several tools. It serves no presentation tools, because those are custom tools declared in the agent manifest and executed by the portal; accordingly, `stage_shows_preview` is off. It has no `load_skill`, since the Managed Agents platform loads skills itself. A `run_analysis` tool is absent from the server too.